Imagine a Claude API request with five tools, one of which has a schema that refers to itself through `$ref`. Four of them can still be called from Claude's code through programmatic tool calling, each listing a code execution version (`code_execution_20260120` or later):

```json
"allowed_callers": ["code_execution_20260120"]
```

The fifth needs no schema change, because the same recursive schema is valid when Claude calls the tool directly. Leave `allowed_callers` off that tool, or give it the value `["direct"]`, and it becomes a direct-only tool.